A survey-analysis product requests schema-bound output from claude-sonnet-5-5 and sets `fallbacks: "default"`. The developer expected a newer model to rescue refused requests, but some refusals simply stand.

Server-side fallback, the Claude API beta (header `server-side-fallback-2026-07-01`) that hands refusals to another model, has a rule for this combination. When a request has a schema, through structured outputs or strict tool use, and the requested model is Claude 5.5 or earlier, the default setting skips models later than Claude 5.5.

To reach one of those later models, the developer has to list it by name in `fallbacks`. That is the only route to it for such a request. The attempt then runs under the listed model's own rules, and in rare cases it stops with `schema_enforcement_failed`. The product's response handling should cover that outcome alongside an ordinary refusal.